**The three calls in a self-correction chain**

A self-correction chain on the Claude API has three steps, and each one is its own API call:

1. Generate a draft.
2. Have Claude review that draft against criteria.
3. Have Claude refine the draft based on the review.

Among prompt chains, meaning tasks broken into sequential API calls, this pattern is the most common. Keeping the steps as separate requests gives the application a point after each one where it can log the result, evaluate it, or branch to a different path.